An assistant prefill is a final assistant turn in the Messages API `messages` list that the model picks up and continues. Claude Haiku 4.5 allows a prefill as long as thinking is off. Claude Haiku 5.5 does not allow one: it returns a 400 error, and turning thinking off makes no difference. Requests to Claude Haiku 5.5 must have a user turn as the last entry in `messages`.